The default perf columns of the full viewer in the `/claude-api build-eval` workflow display per-case performance data for a Claude app. They are filled from keys on each `results.jsonl` row, which are read by exact name:

```
latency_s
tool_calls
web_searches
usage: {input_tokens, output_tokens, cache_read_input_tokens, cache_creation_input_tokens}
```

A runner that skips some of these, or measures other fields, declares its own columns through `perf_fields` in `_state.json`.